**Choosing which event previews a Bedrock thread stream sends**

Previews on a Claude Managed Agents (beta) thread stream on Amazon Bedrock are opt-in per event type: anything not asked for is not previewed. Two types are available, the agent's message (`agent.message`) and the agent's thinking (`agent.thinking`). A client lists one or both by passing, and if needed repeating, the `event_deltas[]` query parameter of Stream Session Thread Events, typed as an array of `BetaManagedAgentsBedrockDeltaType`. Requesting only thinking previews looks like this:

```
GET /anthropic/v1/sessions/{session_id}/threads/{thread_id}/stream?event_deltas[]=agent.thinking
```